**Seeing which groups exist and who is in them**

Finding out who belongs to a group starts with the group's ID. The Claude Compliance API enumerates RBAC (role-based access control) and SCIM-provisioned (identity-provider-synced) groups at `GET /v1/compliance/groups`, and fetches a single one through Get Compliance Group. With an ID in hand, call List Compliance Group Members, shown below in cURL. Paging on both lists follows the organization users endpoint, using `limit` and `page`.

```bash
curl --fail-with-body -sS -G \
  "https://api.anthropic.com/v1/compliance/groups/rbac_group_01P9qRsTuVwXyZa2BcDeFgHjK/members" \
  -H "x-api-key: $ANTHROPIC_COMPLIANCE_ACCESS_KEY" \
  -H "anthropic-version: 2026-10-21"
```